**An automatic safety net that won't work behind a signed summary**

A developer might plan to request one summary by hand, then let the Claude API compact automatically if the conversation later crosses a token threshold. That plan fails for as long as requests include the signed summary. The manual step is on-demand compaction, a beta feature that returns a `compaction` block with a signature, and no request carrying that block can run the automatic kind, which is threshold compaction, `compact_20260112`.